**Auto-review in Claude Science**

Auto-review has Claude check its work when it finishes an analysis, not partway through. In Claude Science in Claude it is off until you turn it on, even if it was on in the standalone app, and it draws down usage faster. Team and Enterprise admins need to allow it first. If it doesn't run in a chat added from the app, start a new chat. With auto-review off, the Reviewer can still be run on demand.